**Design note: labeling local photos with Claude Opus 5.6**

*Goal.* A script sends local photos to the Claude Messages API and records one label per photo: `indoor`, `outdoor`, or `unclear`.

*Image input.* Each photo goes in as a base64 `image` block, placed in the `user` message's `content` array next to a `text` block. In Python, where `image_bytes` holds the file's contents:

```python
import base64

image_data = base64.standard_b64encode(image_bytes).decode("utf-8")
content = [
    {
        "type": "image",
        "source": {"type": "base64", "media_type": "image/jpeg", "data": image_data},
    },
    {"type": "text", "text": "Was this photo taken indoors or outdoors?"},
]
```

*Manual trials.* To try one photo without writing an encoder, pass YAML to `ant messages create <<'YAML'` in the `ant` CLI. The `@` prefix encodes a binary file as base64 automatically:

```yaml
source:
  type: base64
  media_type: image/jpeg
  data: "@./vision-example.jpg"
```

*Output control.* A prefill, meaning an `assistant` message placed last for Claude to continue, isn't available, because `claude-opus-5-6` returns a 400 error for one. Two alternatives were weighed. Describing the format in the `system` field suits output other than schema-following JSON, and the code would need to check the returned text. Structured outputs, set through `output_config.format`, make the response follow a JSON schema, and an `enum` in that schema holds a value to fixed options.

*Decision.* Use structured outputs with an `enum` of the three labels.

*Caveat for a model change.* On Claude 5.5 and earlier models, the `enum` limits the options apart from capitalization. If the script moves to one of those models, it should compare labels without regard to case.